**When I set up risk detection on self-hosted Claude Managed Agents, I unchecked our billing agent by mistake. Do I have to turn the whole feature off and start over to include it?**

No, the selection can be changed while risk detection stays on. Open the **Risk detection** page in the console on your server, click **More actions** (the ⋯ button), and then click **Select agents**. That is where you change which agents risk detection reviews, whether you're adding the billing agent or leaving out one that you originally included.

The same **More actions** menu also holds **Auto-pause** and **Turn off risk detection**, and you don't need either of them for this change.